**SDK thread helper: two behaviors that matter for async tools**

The SDK's thread helper manages message threads, the Claude Messages API beta (`message-threads-2026-08-12`) that stores a conversation server-side briefly. Two of its behaviors affect async tools. First, its replay, which resends the full conversation in a new thread, repeats a running result or a late result as you sent it. Those are the async tools terms for results sent while a call is unfinished and results delivered afterward. Second, when a call to the helper fails before a response starts, API errors included, the helper drops that call's messages. Your code must send them again.